After adding `cache_control` to a recipe-planning app's Messages API calls, a developer sees that the first request in a session costs more for input than it did before. He suspects a billing mistake.

The charge is expected under prompt caching, which stores a prompt prefix for reuse. Tokens written into the cache cost more than base input tokens, and the premium depends on the TTL, the time an entry lives. A write with the 5-minute TTL costs 1.25 times the base input price, and a write with the 1-hour TTL costs 2 times. On Claude Opus 5.6, where base input is $4 per million tokens, that means $5 or $8 per million tokens written. The savings arrive on later requests that read the entry; read prices differ by model, and on Claude Opus 5.6 a cache hit costs $0.20 per million tokens.